**We've shipped `ANTHROPIC_CUSTOM_HEADERS` through Claude Code server-managed settings for a while with no prompts. After upgrading, some people get an approval dialog. What changed?**

Versions before Claude Code v2.1.251 applied any delivered `ANTHROPIC_CUSTOM_HEADERS` value without the security approval dialog. From v2.1.251, approval depends on which headers the value contains.

A header that merely tags a request, like `Accept-Language`, still applies silently. Approval is needed for a line that names a credential, an org or tenant selector, a routing or host override, or a header affecting API behavior. Examples include `Authorization`, `X-Api-Key`, `Host`, `anthropic-beta` and the `X-Amzn-Bedrock-*` headers. Check the value your Team or Enterprise organization delivers for lines of those kinds; the prompt shows up in sessions where Claude Code asks users to approve settings.